An internal auditor is writing down what engineers can still change after IT locked down Claude's shell commands. Her draft says "nothing," and a senior engineer tells her that is wrong.

Under a managed Bash sandboxing policy in Claude Code, developers can add their own entries on top of the administrator's managed entries for six sandbox keys:

- `excludedCommands`
- `filesystem.allowWrite`
- `filesystem.ask`
- `network.allowUnixSockets`
- `network.allowMachLookup`
- `ignoreViolations`

Developers also have three other ways to add paths that sandboxed commands can write to: `Edit` allow rules, the `permissions.additionalDirectories` setting and the `--add-dir` flag. Her report should give particular weight to `excludedCommands`, because matching commands can run unsandboxed and reach the same files, credentials and hosts as the developer. Bash sandboxing isn't a security boundary.